**Which Windows setup gives Claude Code sandboxing?**

Sandboxed command execution on a Windows machine requires running Claude Code in WSL 2, because sandboxing is not supported on native Windows or in WSL 1. The same environment is the fit for projects built on Linux toolchains. When the work centers on Windows-native projects and tools, running Claude Code directly on Windows is the matching choice. WSL 1 serves as the fallback for machines where WSL 2 isn't available. The decision rests on where the projects are located and which features are needed.